**No error, but the plugin's skills, agents, and hooks are missing**

You start Claude Code with a local plugin path, see no error, and find none of the plugin's skills, agents, or hooks. Check whether the path is a marketplace root and not a plugin root. Claude Code leaves `marketplace.json` unread in that case, so nothing under `plugins/` gets loaded. Versions before v2.1.281 instead produced a single empty plugin carrying the directory's name. The fix is to give `--plugin-dir` the folder that contains `.claude-plugin/plugin.json`.